Perhaps you want a document review divided in a particular way, or you have a preference about what happens after an agent fails. Say so to the agent in your Claude Managed Agents session. That agent writes the workflow, a program that runs many agents and combines their results, so telling it is the way to shape the resulting workflow run, which is a beta capability.